Thirty days of storage for captured local session content, and local results limited to Claude Code and Cowork: some Claude Enterprise organizations see both behaviors at `/v1/compliance/apps/sessions/local`, the Compliance API path for sessions on users' machines. Local sessions from products such as Claude Science or Claude for Microsoft 365 are missing there. These limits apply to organizations that have HIPAA readiness enabled.